**Q: Which HR systems can Anthropic's HR Plugin connect to, and what does each kind give it?**

The HR Plugin's README lists three HR-specific categories of MCP integration, each with example tools. HRIS, with Workday, BambooHR and Rippling as examples, supplies employee data, org structure and PTO balances. ATS, with Greenhouse, Lever and Ashby as examples, supplies the candidate pipeline, interview schedules and offer tracking. Compensation, with Pave and Radford as examples, supplies market benchmarks and comp band data.

Those names are examples only. For the full list of supported integrations, check the `CONNECTORS.md` file of Anthropic's HR Plugin.